**Q: I've written MCP servers for a while and remember `Implementation` as basic metadata plus a version. What did SEP-973 add to the type?**

Two optional members. The Model Context Protocol proposal SEP-973 (created 2025-07-15) extends the TypeScript interface that describes an MCP implementation to this:

```typescript
export interface Implementation extends BaseMetadata {
  version: string;
  icons?: Icon[];
  websiteUrl?: string;
}
```

`version` is a required string. `icons` is an optional list of `Icon` objects, each with a required `src` URI and optional `mimeType` and `sizes`, which clients can use to display the implementation in a user interface. `websiteUrl` is an optional URL of the implementation's website. SEP-973 preserves the design as accepted, so compare it with the current MCP specification for any later changes.